Any network operation in a Python MCP server should be awaited, and each async function should be declared with `async def`. HTTP clients should be used in async style, inside proper context managers. These expectations are checkbox items in the Quality Checklist of the Python MCP Server Implementation Guide, found in the mcp-builder skill of the anthropics/skills repository, and they are split between its Implementation Quality and Code Quality groups.

```python
@mcp.tool()
async def query_data(query: str, ctx: Context) -> str:
    '''Access lifespan resources through context.'''
    db = ctx.request_context.lifespan_state["db"]
    results = await db.query(query)
    return format_results(results)
```